Step 12 of the agent playbook from Anthropic's forward deployed engineering (FDE) team is Plan the rollout. In it, teams decide among three options: release the agent all at once, release it for certain case types first, or run a time-boxed pilot. A phased rollout starts with the case types where the agent did best in production shadow mode, the earlier step in which the agent runs on live cases alongside the current process without its outputs being acted on. The team then widens the scope.